**I already scan `repl` code for connector calls in Claude Science transcripts. Do I need the same code scanning for Claude Code and Cowork local sessions in the Compliance API?**

No, those two products expose connectors by name. In local session transcripts from Cowork and Claude Code, each connector (MCP server) tool is called under its own `mcp__<server>__<tool>` name, and that string is the `name` of the `tool_use` block. Matching on `name` identifies both the server and the tool.

Claude Science is the different case, because its connector calls are embedded in code passed to the `repl` tool. To pick the right logic, branch on the session's `product_surface`: `cowork`, `claude_code` or `claude_science`. These endpoints are limited to Claude Enterprise organizations.